**Q: So a citation tagged `[settled]` in a reg-gap-analysis output can go into a filing without checking?**

No, it still needs checking before filing, only at lower priority. In the reg-gap-analysis skill of the privacy-legal plugin (Anthropic's claude-for-legal repository), `[settled]` is one of three tiers for citations that come from model knowledge. It marks stable, well-known statutory and regulatory references that are unlikely to have changed. The skill's examples are GDPR Art. 33, CCPA § 1798.100 and FTC Act § 5. Its instruction for this tier reads: "Still verify before filing, but lower priority." The other two tiers are `[verify]` and `[verify-pinpoint]`.